**When `write` and `edit` refuse a path**

You can mark directories on a self-hosted Claude Managed Agents (beta) worker so that the agent's `write` and `edit` tools decline to touch anything beneath them, for instance a folder of templates that should stay unchanged. The protection stops at the file tools. It is not a sandbox, and `bash` is unconstrained by it. Such directories are listed on `AgentToolContext`, the SDK object that holds the working directory and path policy, under `read_only_roots` (TypeScript: `readOnlyRoots`; Go: `ReadOnlyRoots`).